**Q: How does the trade-study-report skill rank design options?**

The trade-study-report skill in the Claude for Manufacturing plugin ranks options by weighted total. A trade study scores each design option against a set of criteria, and each criterion carries a weight for how much it matters. In Step 3 of its workflow, the skill multiplies each score by its criterion's weight, sums those products per option, and ranks the options on the result. The scores already exist when this step runs. They come from a `design-space-explore` variant manifest, a simulation report, or engineering judgment stated as judgment, because the skill does not run analysis itself.